**Q: We want our integration to manage opening hours and holiday-style closures in Zoom Contact Center. Which classic scopes cover that?**

Two operating hours scopes cover business hours and closures, according to the Zoom plugin for Claude's classic OAuth scopes reference. For viewing, `contact_center_operating_hours:read:admin` is associated with List business hours, Get business hours, List closures and Get a closure set.

For changes, `contact_center_operating_hours:write:admin` is associated with creating, updating and deleting business hours, and with creating, updating and deleting a closure set. Its description reads "Manage all contact center operating hours information".